Grouping limits for projects in the Usage and Cost Analytics API cover any request that groups by project, by project tag, or by both. A request that only filters by project or project tag falls outside them. Breaking one of the limits returns a `400` error. Chat and session tags are handled apart: a report that includes them follows the limits on grouping by `tags.claude_apps`. Reporting by project and project tag is in beta under the header `analytics-usage-cost-2026-08-24`.